**Continuing a Claude Code session from another provider**

A session from a different provider stopped resuming without a question as of Claude Code 2.1.359 (January 5, 2027). Claude Code asks first, except in a run with `-p`, where it halts instead. The check applies to three ways of picking a session back up: the `/resume` command and the `--resume` and `--continue` flags.